**Q: I've been building stateful servers for a while and I worry that passing IDs around is a weaker substitute for MCP sessions. Do I lose anything I could express before?**

By the reasoning of SEP-2567 (created 2026-03-11), which removes sessions from the Model Context Protocol, explicit IDs are the more expressive option. A session gives exactly one scope per connection. Explicit IDs, which are server-minted handles that the model passes into later tool calls, give as many scopes as the model creates, and each one can be shared or isolated independently. Whatever a session could express can be reproduced with a single ID that the model creates at the start of the conversation. The converse does not hold: two separate baskets from two `create_basket()` calls, one shared with a subagent and one kept apart, don't fit into one per-connection scope.